`claude_file_...` IDs that the Claude Compliance API cannot resolve produce a 404 body like this one, from the file endpoints and the generated-file endpoints alike:

```text
File not found: 0d3b8f72-6c1e-4a59-b2de-7f4c9a1e5b60
```

The value shown is the file's underlying UUID, not the ID that the request sent. Reconcile the file against recent `claude_file_uploaded` or `claude_file_deleted` activities. One case comes first: if the ID was taken from `generated_files`, look up the chat it came from instead.